**Can I make the model consult the advisor on a particular request?**

*I added the advisor tool, but the executor decides when to use it. Is there a switch that makes the call mandatory?*

Yes. With the beta advisor tool (header `advisor-tool-2026-03-01`) on the Messages API, `tool_choice` makes the executor, the model doing the task, consult the advisor model. In the Python SDK, pass this argument:

```python
tool_choice={"type": "tool", "name": "advisor"}
```

Java and PHP spell the parameter `toolChoice`, while C# and Go use `ToolChoice`.

Two situations produce a `400 invalid_request_error`. One is an executor model that rejects forced tool use. The other is a request with manual extended thinking, `thinking: {type: "enabled"}`, in place of adaptive thinking.